# Worked example: which Bash commands count as reading a file in Claude Code

Before Claude Code's Edit tool changes a file, its read-before-edit check asks whether Claude has read that file in the current conversation. Suppose the session runs Claude Opus 4.6, which, like Claude Haiku 4.5 and older models, always needs the read. Claude wants to edit `notes.txt` and could look at it in three ways:

```bash
grep TODO notes.txt          # A
cat notes.txt | grep TODO    # B
sed -n '1,40p' notes.txt     # C
```

Command A counts if it prints matching lines. If the search finds nothing, none of the file's text was shown and the check still applies. Command B does not count, because it uses a pipe. Command C counts when it prints text from the file. The qualifying commands are `cat`, `nl`, `bat`, `batcat`, `head`, `tail`, `sed -n 'X,Yp'`, `grep`, `egrep`, `fgrep`, and `rg`, each run on one file without pipes or redirects. A read cut short with a `PARTIAL view` notice would not satisfy the check.

A qualifying view has a second effect: Claude Code loads any subdirectory `CLAUDE.md` and path-scoped rules that apply to `notes.txt`.

On models newer than Claude Opus 4.6 and Claude Haiku 4.5, an unread file can be edited when the Read tool is available and reading it needs no permission prompt.

Command B has a separate quirk on Windows. Some read-only Bash commands like it can run inside Claude Code, without `cat` or `grep` being started as programs. Setting `CLAUDE_CODE_DISABLE_IN_PROCESS_SHELL_READS` to `1` sends them to Git Bash when your security or audit tools need that.